Devika administers Slack and Claude for a publishing group on the Enterprise plan, with two connected workspaces and dozens of channels. She has been adding the same connectors and instructions to one channel after another, and she keeps missing some.

Claude Tag, Claude working in Slack channels, solves this with bundles and inheritance. A bundle is a named set of connectors, repositories, domains, plugins, and instructions that can be added to more than one place. Per-channel access has three levels, Slack, workspaces, and channels, and bundles are inherited down through them.

At `claude.ai/admin-settings/claude-tag`, Devika opens the **Channels** tab under **Claude's access**. Selecting **Slack** changes how Claude works everywhere, while selecting a workspace or channel changes that one place. A channel's own access adds to what it inherits, so for one editorial channel needing more, she opens its page, clicks **Add** under **Claude's access**, and picks **Bundle**.